# Questions and Answers on the Boundaries of /policy-drafting

These answers concern the `policy-drafting` skill in the employment-legal plugin of Anthropic's anthropics/claude-for-legal repository.

**Can the draft be published as it stands?**
No. It is marked "Draft, not a policy in effect." The skill warns that a published handbook policy can bind the company as a contractual promise in several states, and that policies on wages, leave and accommodation are routinely read against the employer. A licensed attorney, solicitor, barrister or other authorised legal professional must review it, edit as needed and take professional responsibility before rollout.

**Who approves the policy and tells employees?**
A human approves it. Communication to employees is an HR workflow that the skill leaves alone.

**What happens after approval?**
The handbook-updates skill takes over, diffing the policy against the current handbook and flagging what changes.

**What if the company starts employing people in a new state?**
Only jurisdictions in the footprint, the company's states and countries, are covered. The skill should be re-run when the footprint expands.

**Will Claude ask which matter the policy belongs to?**
That depends on `## Matter workspaces` in the practice-level CLAUDE.md. In-house users have `Enabled` set to `✗` by default, and the skill then works from practice-level context. With workspaces enabled and no active matter, Claude asks the user to run `/employment-legal:matter-workspace switch <slug>` or say `practice-level`. For an active matter it loads `matter.md` and saves outputs to `~/.claude/plugins/config/claude-for-legal/employment-legal/matters/<matter-slug>/`.

**Can it read another matter's files?**
It is told never to do so unless `Cross-matter context` is `on`.